Sales history does not need to travel in a delegation message when the recipient can read the files itself. In the StockPilot workshop, both the main agent and its forecasting subagent see `/mnt/user/data/`, and the subagent can work on the whole history through Bash. For that reason the `forecasting` skill limits the handoff to the SKU, the product flags and the horizon, and stresses leaving out the history rows when delegating to the callable agent named `forecaster`.